Harness/infra failures, in the `/claude-api hillclimb` workflow for tuning a Claude-powered app against a fixed eval, are cases that errored before the model returned anything a grader could score. Typical causes are an auth failure, a timeout, a rate limit, or a problem setting up the environment. The remedy is to fix the harness, the code that runs the eval cases. Until that repair is done, errored cases are excluded from the denominator used to compute the score.